**Collection and item paths for organization webhooks**

The collection path `/v1/organizations/webhooks` and the item path beneath it carry the six Admin API requests for organization webhook endpoints, the URLs where Anthropic sends events about your organization (Claude API, beta).

```
GET    /v1/organizations/webhooks
POST   /v1/organizations/webhooks
GET    /v1/organizations/webhooks/{webhook_endpoint_id}
POST   /v1/organizations/webhooks/{webhook_endpoint_id}
DELETE /v1/organizations/webhooks/{webhook_endpoint_id}
POST   /v1/organizations/webhooks/{webhook_endpoint_id}/regenerate_signing_secret
```

In order, these list, create, read, update, and delete endpoints, and replace an endpoint's signing secret. Each one requires the header `anthropic-beta: webhooks-2026-10-07`. The SDK and the CLI attach it automatically.